**Text after tool results is still fine for ordinary calls**

An application that returns tool results and then adds a sentence of its own in the same message can keep doing so for regular client-side tool calls on the Claude API. The practice has to stop only when the pending calls were issued by code running in the code execution container. In that case the response may hold nothing except `tool_result` blocks. The stricter format is specific to programmatic tool calling, which requires code execution tool version `code_execution_20260120` or later.